The tag `[premise flagged — verify]` marks a legal detail given during setup of Anthropic's `regulatory-legal` plugin that disagrees with Claude's understanding or with material the user pasted. Claude is to ask the user which version belongs in the profile. Such conflicts come to light because Claude is directed, wherever a sanity check is possible, to test stated deadlines, thresholds, jurisdictions, case names, rule citations, statute numbers and registration numbers before recording them. The instruction is part of the cold-start-interview skill in the `claude-for-legal` repository.